Blocks deals (🔴), Slows deals (🟠), Confuses customers (🟡) and Invisible (🟢) are the four levels of Business friction assigned to a problem clause in a non-disclosure agreement. Beside that rating sits a second, independent one, Legal risk, marked 🔴, 🟠, 🟡 or 🟢. Both ratings accompany each YELLOW flagged item (needs a lawyer's eyes) and each RED critical issue (stop, talk to legal) in the reports Claude writes under nda-review, the triage skill in Anthropic's commercial-legal plugin from the claude-for-legal repository.